`anthropic-beta: ce-plugins-2026-09-01` is a header that the Download Plugin Version Archive endpoint of Anthropic's Plugins API (Claude Enterprise only) accepts but does not require. A request that leaves it out must send `anthropic-version`, as this call does:

```bash
curl https://api.anthropic.com/v1/organizations/plugins/$PLUGIN_ID/versions/$VERSION/content \
    -H 'anthropic-version: 2026-10-21' \
    -H "Authorization: Bearer $ANTHROPIC_API_KEY"
```